**Before removing a geography from the workspace allowlist**

Removing a geography from a workspace's allowlist affects existing Claude Managed Agents work as well as future work. Take an agent pinned to `"global"` in a workspace that stops allowing `"global"`: its running sessions refuse any further turn, and creating a new session from it is no longer possible. There is no grandfathering, since workspaces depend on these pins for compliance. The agents affected are those whose `inference_geo` value has dropped out of `allowed_inference_geos`.